`account:update:owner:master` and `account:update:owner:admin` are the granular OAuth scopes for the Zoom endpoint "Update the account owner". That pairing is according to granular-scopes.md, the reference of Zoom API endpoints and their scopes in the oauth skill of the partner-built Zoom plugin in Anthropic's knowledge-work-plugins repository, where the endpoint sits in the Accounts table under Zoom Account.